Ingrid is preparing a new collector that isn't ready for traffic. She wants its configuration stored with the Claude API now, and she would like to avoid deleting and retyping settings each time traces need to be off.

A Claude API telemetry destination, which is a registered OpenTelemetry endpoint, has a boolean for this: `traces.enabled`. It decides whether the destination receives traces. When it is false, the destination keeps its other settings. On create it defaults to true and cannot be null, so Ingrid sets it explicitly in the body of `POST /v1/organizations/telemetry_destinations`:

```json
{
  "endpoint_url": "https://gateway.example.com",
  "workspaces": { "type": "all" },
  "traces": {
    "enabled": false,
    "max_content_bytes": 4096
  }
}
```

The returned object shows `traces.enabled` as false and still holds the size limit that she entered.